A nurse on holiday abroad needs to ask a train attendant about a connection, and she cannot read the notices posted on the platform. She has her Android phone with her. Anthropic's Claude Android app, launched on July 16, 2024, lists multilingual processing among its features. Anthropic describes this as real-time language translation with two purposes: helping users communicate, and translating aspects of the world around them. The nurse's situation involves both. She can use Claude to translate what she wants to say to the attendant, and she can use it to make sense of the posted notices. Translating menus while traveling is another example that Anthropic gave for the app.